**Q: I don't call `parse()` anywhere, only the streaming helper and the tool runner. So I'm spared those validation exceptions, right?**

Not if you set an output format. Consider `schema_enforcement_failed`, the stop reason that models later than Claude 5.5 can return when structured output misses the schema. In the Claude Python and TypeScript SDKs, a stream helper with an output format raises the same error as `client.messages.parse()` when the JSON is cut short: `pydantic.ValidationError` in Python, `AnthropicError` in TypeScript. The error doesn't name the stop reason. A tool runner with an output format can raise it too, so catch it around both. As for tool calls that stay in the failed response, the tool runner doesn't execute them, apart from some exceptions.